**`plugin.scope` in Claude Code's plugin loaded event**

`plugin.scope` is a field of the OpenTelemetry plugin loaded event that Claude Code emits, and it reports where a plugin came from. It keeps doing so when `plugin.name` and `marketplace.name` are masked as `third-party`, which happens for community and third-party marketplace tiers unless `OTEL_LOG_TOOL_DETAILS=1` is set. Example values are `org`, for a plugin that the organization's managed settings enable, and `user-local`, for any other third-party plugin. These two are not the full list of values.